**Q: MCP toolset on a Bedrock agent, Terraform data source. What attributes?**

Three, all read-only. The `anthropic_beta_bedrock_agent` data source in the Anthropic Terraform provider represents a Managed Agents agent on Amazon Bedrock, and its nested schema `tools.mcp_toolset` has:

- `mcp_server_name` (String)
- `configs` (Attributes List)
- `default_config` (Attributes)

The types of the last two differ. `configs` is a list whose entries each have `name`, `enabled` and `permission_policy`. `default_config` is not a list; it is the resolved default configuration for all tools from an MCP server, with `enabled` and `permission_policy`. The MCP servers that the agent connects to are reported in a separate top-level attribute, `mcp_servers`.